Superhuman Mail's plugin for Claude includes calendar tools and read-status tools among the 24 on its marketplace page. The calendar tools include `create_or_update_event` and `get_availability`. The read-status tools include `get_read_statuses` and `get_read_status_feed`. Scheduling events and checking Read Statuses both appear in the listing as tasks that users can do from Claude.